A parser at a fleet-maintenance software company crashes on some rows of a CSV from Anthropic, and the developer wonders whether to upload his client roster and let Anthropic do the comparison.

No upload is involved. The file is Anthropic's zero data retention (ZDR) eligibility list, and matching end customers (the company's own clients) against it happens on the company's own systems. End-customer names aren't sent to Anthropic for this check. He can use his own tools or the matching script from the Anthropic account team.

The format is small: a header row and two columns, `legal_name` and `domains`. When a company has several domains, semicolons separate them, and some companies have none. His parser should therefore split `domains` on semicolons and accept an empty value. It then compares each end customer's domain and legal name with the rows.